`tinydot-sites` is a skill in the Tinydot plugin for Claude. It applies when a person is working on their tinydot sites and the tinydot folder is not on the computer in use, as with Claude on the web, Claude on a phone, or Cowork. The skill makes and changes sites through the tinydot connector.